A `UserPromptSubmit` hook that spawns subagents in the Claude Agent SDK can loop forever. One path into the loop is a background subagent reporting back, which runs the hook again, which spawns more subagents. Guard against it with a shared variable that caps how many times the hook spawns, and reset the count when your app sends the user's next prompt. The cap of 1 in this TypeScript sketch is an example value:

```typescript
let spawnCount = 0; // set back to 0 when the app sends the user's next prompt

const onPrompt: HookCallback = async (input, toolUseID, { signal }) => {
  if (spawnCount >= 1) return {};
  spawnCount++;
  // spawn subagents here
  return {};
};
```